**Test plan: the code that interprets a user profile lookup**

*Unit under test:* a back-end function that reads the response of `GET /v1/user_profiles/{id}` for a Claude Platform OAuth app. The service is in beta, so rerun these cases when the API changes. A user profile is the app owner's record for one customer, and the field `connection_status.type` describes its connection to the app whose client ID was sent in `oauth_app_id`.

| # | Input | Expected behavior |
| --- | --- | --- |
| 1 | `connected` | Treats the link as active, without assuming that billing will succeed |
| 2 | `disconnected` | Reports a former customer: once linked, connections now ended (**Unlinked** in the Claude Console) |
| 3 | `not_connected` | Reports a profile never linked to this app (**Not linked**) |
| 4 | `disconnected` with `last_revoked_at` | Records the value as the time the last connection ended |
| 5 | `last_revoked_reason.type` is `revoked_by_admin` or `revoked_by_app_owner` | Shows the matching explanation |
| 6 | An unfamiliar `last_revoked_reason.type` | Keeps the value and doesn't crash |
| 7 | `truncated` set | Flags the connection list as possibly incomplete |

**Notes on the cases.** Cases 2 and 3 must produce different output, since merging them into "not linked" erases whether a link ever existed. Case 6 is there because the two documented reasons are examples only. Case 7 guards the limit on `oauth_connections.data`, which returns up to 100 of the profile's connections to the app. Run it under all three statuses, because the list isn't reserved for `connected` profiles.

**Integration case.** Return `connected` from the lookup, then fail the next customer-billed request. The caller passes only if it handles the `403` codes and the two `402` billing errors. That handling belongs on every request that bills a customer, because `connected` gives no guarantee about who gets billed.